`limit`, `order` and `page` control how the Claude Compliance API delivers messages from a local session, meaning a session on a user's machine in a Claude Enterprise organization. On `GET /v1/compliance/apps/sessions/local/{session_id}/messages`, `limit` defaults to 100 and can be at most 1,000. Messages arrive oldest first unless `order=desc` is passed. Paging uses `page` together with the response's `next_page`. Because a page can stop early at the response size limit, a short page isn't the end, so continue until `next_page` is `null`.